Four fields follow the `type` of a `github_repository` resource in Claude Managed Agents. `url` points to the repository, `mount_path` sets where it is mounted, `authorization_token` carries the GitHub token, and `checkout` selects a branch. The Python dict below reads the token from an environment variable and goes in a session's `resources` list:

```python
import os

repo = {
    "type": "github_repository",
    "url": "https://github.com/owner/repo",
    "mount_path": "/workspace/repo",
    "authorization_token": os.environ["GITHUB_TOKEN"],
    "checkout": {"type": "branch", "name": "main"},
}
```